**Do I need a separate code path for `server_timeout` stops, or can my Java `max_tokens` continuation logic handle them?**

Reuse it. In Resumable Messages, a Claude API beta (header `resumption-2026-10-08`), a `server_timeout` stop that carries a resumption token is resumed exactly as you resume a `max_tokens` stop. The token is the value that a later request sends to continue the turn.

The branch you do need is for stops that have no token. At `max_tokens`, `server_timeout` or `pause_turn`, such a stop has a `resumption` field of type `unavailable` inside `stop_details`. The Java SDK calls that container `stopDetails`, and so does PHP. In the C# and Go SDKs, the names are `StopDetails` and `Resumption`.